Two engineers run the whole back end of a small gardening app. They want their Claude-based helper to look things up online, but neither has time to build and maintain a system for querying the internet.

Web search on the Anthropic API, introduced on May 7, 2025, removes that job. Anthropic said developers can build AI solutions that tap into current information without needing to manage their own web search infrastructure.

The setup happens in the request itself. The engineers enable the web search tool when they make requests to the Messages API, the interface through which their app calls Claude. Doing so adds current, real-world data to the knowledge Claude already has, and answers drawn from the web come back with citations to the source materials.